**`/tui classic`**

`/tui classic` is the name that Claude Code 2.1.327 added for its non-fullscreen renderer. The addition did not retire the other name, because `/tui default` still works. Either command therefore refers to the renderer that is not fullscreen in Anthropic's terminal coding tool.

```
/tui classic
/tui default
```